`egress.gateway.resources.limits.memory` should be set to `1Gi` when you upgrade self-hosted Claude Managed Agents on Kubernetes from 0.17.0 or earlier and use the egress gateway. Set it in two cases: you pass `--reuse-values`, or your sandbox values file has a lower limit. Below that amount, the egress gateway can run out of memory and cut off your sandboxes.